**Q: I've packaged my local server as an MCPB so it can go into Claude's directory as a desktop extension. That's still the way to list a local server, right?**

That route has closed. Desktop extension listings in the Connectors Directory are deprecated, and the directory no longer accepts local MCP servers packaged as MCP Bundles (MCPB).

To distribute a local MCP server through the directory now, include it in a plugin and submit the plugin. The **MCP connector** option in the developer portal at claude.ai/directory/manage won't take it either, because that option is for remote, internet-hosted servers and asks for an `https://` URL. The plan, role and organization requirements for submitting are the same for plugins as for connectors.